# How to roll out the Slack connector for claude.ai

The Slack connector lets Claude in claude.ai search a Slack workspace's channels, direct messages, and files. It is offered on Team and Enterprise plans. The rollout involves three roles, and the order matters because the Claude app in Slack has to be installed before the connector is enabled.

## Slack admin: install the Claude app

1. Open the Claude app's listing in the Slack App Marketplace.
2. Select **Add to Slack**.
3. Review the app and approve it for the organization.
4. Deploy it org-wide, or choose specific workspaces.

## Owner: enable the connector once

In claude.ai, an Owner goes to **Organization settings > Connectors** (claude.ai/admin-settings/connectors) and enables the Slack connector. This is done a single time for the whole organization. It is only the first of two stages, since every member still has to connect their own account.

## Each member: connect an account

1. Go to **Customize > Connectors** in claude.ai (claude.ai/customize/connectors). **Customize** is the page that holds connectors, skills, and plugins.
2. Find **Slack** in the list.
3. Select **Connect**.

A successful connection is visible on the same page: the **Connect** button on the Slack connector now reads **Disconnect**.

The two claude.ai pages have similar names and different jobs. **Organization settings > Connectors** is where the Owner makes the Slack connector available to the organization, and **Customize > Connectors** is where a member links their own account.